**Three answers to "the server isn't done yet" in MCP**

The Model Context Protocol (MCP) has several concepts for unfinished work, including Tasks, `subscriptions/listen` and progress notifications. Because multiple Working Groups handle them, the risk is three mechanisms with no common lifecycle, no common way to cancel and no common error surface. The maintainers want them to compose. To that end, the 2026-11-16 roadmap, which reflects current thinking only, asks the Transports and Tasks & Events Working Groups, joined by the Agents Interest Group, to check that emerging primitives like Tasks and Triggers work together and suit concrete use cases. It calls this work a composition review.